**Pause before stacking the next change**

A score shift with no matching shift in how often the agent used the mechanism is a reason to stop and diagnose. In eval hill-climbing for a Claude-powered app, that mismatch probably comes from noise or from an artifact of the eval harness, and the cause needs identifying before a further edit goes in. The pre-loop wiring probe cannot settle it, since the probe only showed that the mechanism is able to work. Evidence for the current round comes from the engagement rate, which `/claude-api hillclimb` tracks as its own column.